Enterprise Frontier Safeguards (EFS), which lets an organization bring its own storage and do its own review, has a particular role on two platforms. On Claude Models on Google Cloud (Anthropic managed) and on Claude Platform on AWS, using EFS is the only way to turn off Anthropic Human Review, the review of automated safety monitoring findings by a small, specialized Anthropic team.